**When do I dig an old CA fingerprint out of our records?**

*Doing a Claude Enterprise MCP tunnel check. We keep notes on past certificate authorities. Do any of them belong on the expected list?*

Add the old certificate authority's (CA's) fingerprint from your records in either of two cases:

1. A CA replacement failed or isn't finished, or a CA was lost, and a proxy might still serve the old server certificate. Proxies on added hosts count.
2. An install that has ever connected to this tunnel prints nothing, or prints a fingerprint that an Owner doesn't find under **Certificates** on the tunnel's page.

One case is enough. The reason is that a proxy can use an old CA that the fingerprint command doesn't print.